**My serializer drops blank values. Will that break tool use with thinking?**

*Before replaying Claude's response, our code removes anything with an empty string. The thinking block has no text, so it gets removed.*

Exempt that block from the cleanup. During tool use on the Claude Messages API, a `thinking` block is still required in the next request even when its text is empty. Anthropic's example with `claude-opus-5-6` sends it back exactly as received, `signature` included, in the `assistant` message and ahead of the `tool_use` block that holds the tool call:

```json
{
  "role": "assistant",
  "content": [
    { "type": "thinking", "thinking": "", "signature": "EosnCkYICxIMMb3L" },
    {
      "type": "tool_use",
      "id": "toolu_01T1x1fJ34qAmk2tNTrN7Up6",
      "name": "get_weather",
      "input": { "city": "San Francisco" }
    }
  ]
}
```

Copying the first response's whole `content` array produces this shape.